**We're cleaning up a Claude Tag Bundle with a script. `DELETE` worked on most credentials, but two came back with `credential_read_only`. How do I remove those?**

Someone has to delete those two in claude.ai. The Claude Tag API (beta, for Claude Enterprise organizations only) marks certain Bundle credentials with `read_only` set to `true`. It can list and fetch them, but `DELETE /credentials/{credential_id}` and the update call `POST /credentials/{credential_id}` both return `400` with `credential_read_only`. Edits to them happen in claude.ai as well.

To avoid the failed calls, have the script check `read_only` on each item returned by `GET /credentials`, skip the ones where it is `true`, and print their IDs for a person to handle.